**Q: I figured `ant beta:worker poll --on-work` would export everything to my script, but `ANTHROPIC_WORK_SECRET` isn't there. Bug?**

That is how the command behaves. When the `ant` CLI spawns your `--on-work` script for a Claude Managed Agents self-hosted work item, it leaves `ANTHROPIC_WORK_SECRET` unset. The secret, which is the per-session credential for the worker in the container, arrives in the work-item JSON on the script's stdin. Extract it with `jq`:

```bash
secret=$(jq -r '.secret // empty')
```

Your script then passes that value into the session's container as `ANTHROPIC_WORK_SECRET`. Give it only to the sandbox serving that session, and keep it out of logs.